A refresh token is the part of a stored OAuth login that lets Claude Code get a new token for a Model Context Protocol (MCP) server. If the server answers `401 Unauthorized` to the stored token and the login includes a refresh token, Claude Code refreshes the token and sends the request again. Should that second attempt also be rejected, the `/mcp` server list shows that the server needs authentication, and you sign in again from its menu.